A shipping broker was approved by Anthropic after applying from a link sent by the vendor of its Claude-based email triage tool. Later, its own developers build an internal rate lookup bot that calls the Claude API directly, and they budget several weeks for a second application.

They can drop that from the plan. An approval for Enterprise Frontier Safeguards (EFS, in beta) obtained through a vendor's link also covers requests that the company sends to Anthropic itself.

Setup for those direct requests is still a separate task. The team follows the Finish setup step of the main Enterprise Frontier Safeguards apply process, the one titled Apply for Enterprise Frontier Safeguards. The internal bot fits the program's limit on use: EFS is for an organization's internal use only, unless Anthropic approves the company to offer EFS to its customers.